A higher effort level in Claude helps when a deck must be synthesized from several sources, such as discovery notes, RFPs and past proposals. It gives Claude time to plan how the pieces fit into a cohesive narrative. Claude also reasons more carefully about visual hierarchy and slide structure, so the user spends less time fixing layouts and formatting. The gain in polish is noticeable on decks with data visualizations or complex information.